**Detecting and reporting a pregnancy during a study**

To detect pregnancy, women of childbearing potential (WOCBP) take a serum β-hCG test at screening, followed by urine tests at later visits. Confirmation stops the study intervention immediately, with no more doses given. The sponsor must be told within 24 hours of awareness, whether the pregnancy is a female participant's or that of a male participant's partner, and the report form records the test result, estimated conception date and estimated due date. These requirements make up Section 8.3.9, Reporting of Pregnancy, in Anthropic's clinical trial protocol skill.